An overnight issue-triage agent was supposed to work through a backlog unattended. In the morning, the developer finds it waiting for someone to approve its very first call to an outside service.

This is the default in Claude Managed Agents (beta). An `mcp_toolset`, the `tools` entry covering what a Model Context Protocol (MCP) server exposes, defaults to the permission policy `always_ask`. That policy requires user approval before each tool call. An entry like this one uses the default:

```json
{ "type": "mcp_toolset", "mcp_server_name": "github" }
```

There are two ways forward. The application can handle the confirmation requests, or the developer can change the behavior by setting `permission_policy`, a field accepted on individual entries in the toolset's `configs` array. On Amazon Bedrock, the default permission policy differs.